Weeks were enough to build the MCP server integration that links Claude to a physical AI company's worksite data, because it sat on top of existing data infrastructure. Anthropic's case study credits this work to Presien, which used the Claude Platform connection to extend an agentic intelligence platform meant to flag construction and mining risks before an incident happens, reasoning over live site data day and night. That platform is called /loop.